A team building a live coding tutor watches students lose patience while long explanations trickle onto the screen. They run two back ends on the Claude API: a chat feature on the Messages API and a homework agent on Managed Agents.

Fast mode suits both. It runs the same model with a faster inference configuration and delivers up to 2.5x higher output tokens per second at premium pricing. The switch goes in a different place in each product. In the Messages API, set `speed: "fast"` on the request. In Managed Agents, set `speed: "fast"` on the agent's model object. Status varies by model and platform between available and research preview; on the Claude API, Claude Opus 5.5 is available in both products.

A Messages API call in Python:

```python
client = anthropic.Anthropic()

response = client.messages.create(
    model="claude-opus-5-5",
    max_tokens=4096,
    speed="fast",
    messages=[{"role": "user", "content": "Explain recursion with three examples"}],
)
```